One unchanged list of dependencies can carry different open source license obligations depending on whether the software is deployed as SaaS, shipped as a distributed binary, kept internal only, or embedded. For that reason Claude is directed to settle which of these four deployment models applies first, and to classify obligations only afterward. The ordering comes from the instructions of `oss-review`, a skill in the `ip-legal` plugin that Anthropic publishes in its claude-for-legal GitHub repository.